Seeing how much a stated goal shapes Claude's answer takes three separate chats on claude.ai, one per browser tab. Keep the role, the research area and the request for a step-by-step plan identical, and vary only your goal: learning more about how AI works in the first, accelerating your work with AI in the second, improving its quality with AI in the third. Comparing the three replies completes this exercise from Claude Academy's AI Fluency for Scientists (beta).